An engineer writing instructions for her team's bug-triage agent wants to refer by exact name to the calls it can make when examining recorded user visits. A guessed name would send the agent looking for something that does not exist.

The Subtext connector in the Claude marketplace, which gives AI agents session replay access to real production sessions, lists six session review tools. All of them begin with `review-`:

- `review-list-sessions`
- `review-open`
- `review-summary`
- `review-zoom`
- `review-snapshot`
- `review-close`

Subtext describes its session tools as ones the agent calls directly, to open a session, jump to a moment, and inspect and compare state. She can copy these six names into her instructions. The connector's remaining tools start with `privacy-` and form a separate group.